**Fixing a failed write action without opening writes to everyone**

A write action that fails with a permission error is repaired by adding the missing scope to the affected user's own grant, when a tenant restricts remote Microsoft 365 connector writes in Claude Desktop on 3P to specific users. The error may suggest tenant-wide consent, which would hand the write scopes to all users. If tenant-wide consent is used for a permission that Anthropic introduces later, the tenant-level revocation of write scopes must be repeated afterward. The two tenant-wide routes are the admin consent link and the **Grant admin consent for {your organization}** button on **M365 MCP Server for Claude**.